**Loading CSV into Salesforce in bulk**

Uploaded CSV is not processed until the job's state is changed: `PATCH /jobs/ingest/{jobId}` with `{state:"UploadComplete"}` starts the work, and `{state:"Aborted"}` cancels it. Before that, the job is created by `POST /jobs/ingest` with `object`, `operation` (`insert`, `update`, `upsert`, `delete` or `hardDelete`), optional `externalIdFieldName`, `contentType:"CSV"` and `lineEnding`, and data is sent by `PUT /jobs/ingest/{jobId}/batches` as `Content-Type: text/csv`. Afterward, `GET /jobs/ingest/{jobId}` shows `JobComplete`, `Failed` or `InProgress`, and rows come from `/successfulResults`, `/failedResults` and `/unprocessedrecords`. Anthropic's claude-tag-plugins Salesforce plugin documents this as a Bulk API 2.0 ingest job.